Records sometimes lack the fingerprint of a certificate authority (CA), old or new, that a running proxy on a Claude Enterprise MCP tunnel might still serve. Those two facts are not enough in a leak check. One of the cases for adding another CA to the expected list, such as going back to the old CA, must apply as well. With all three met, that CA accounts for one certificate, every certificate on the tunnel stays unrevoked, and the Owner contacts the Anthropic account team and checks the tokens anyway. This is the allowance for an unrecorded CA.